**Choosing a Python runner that OS package managers carry**

For a one-off Python command in an Agent Skill's `SKILL.md` instructions, the standard recommendation is `uvx`. An author who values installation through an operating system package manager has a dependable second choice that is more widely available there: `pipx`, obtained with `apt install pipx` or `brew install pipx`. Like `uvx`, it isolates each package's environment and is absent from a plain Python install. The package and its version go in quotes after `pipx run`:

```bash
pipx run 'ruff==0.8.0' check .
pipx run 'black==24.10.0' .
```